**`record_key`**

`record_key` is a required string field in the quality register record of Anthropic's claude-for-manufacturing plugin, produced by `ncr-writeup`. It joins the site and the NCR (nonconformance report) reference in the form `<site>_<ncr_ref>`, and it serves as the `ArtifactData` document key in `ncrs`. Running a second time on the same NCR overwrites it.

```yaml
record_key: Fairview_NCR-2026-0141
ncr_ref: NCR-2026-0141
site: Fairview
```